A fourfold gap in prompt cache read prices, $1 versus $0.25 per million tokens, is the only pricing difference among four Claude models. They share $10 input, $50 output, $12.50 for writes to the 5-minute cache and $20 for writes to the 1-hour cache per million tokens. The $1 read rate is charged on Claude Fable 5 and the limited-availability Claude Mythos 5. The $0.25 read rate is charged on Claude Fable 5.1 and the limited-availability Claude Mythos 5.1.